# Design Note: Anatomy of a Destination Comparison Built by Claude

When asked to compare travel destinations, the Claude app delivers a multi-sheet spreadsheet file holding visual comparisons, ratings across 10+ dimensions, cost breakdowns and direct links to tourism resources. Claude designs the file while it searches online for current travel information, and the file can use conditional formatting, formulas and embedded images. Claude Academy's example, a June trip with five candidate destinations, shows how those elements are arranged.

**Columns.** Each of the five destinations occupies a column, so all of them can be compared at a glance. A small thumbnail image sits at the top of every column.

**Rows.** Six groups run down the sheet:

- *Travel Logistics:* flight times, costs, June weather and ideal trip duration.
- *Experience Ratings:* overall scores, plus individual ratings for culture, food, relaxation, adventure, nightlife, shopping and safety.
- *Best For:* family-friendliness and couples appeal.
- *Budget Analysis:* hotel per night, daily expenses and a 7-day total with automatic cost calculations.
- *Key Highlights:* a one-line summary of what makes each place special.
- *Official Links:* clickable links to tourism websites.

**Visual treatment.** In the example, heat maps color the rating rows, with warm colors for high scores and cool colors for lower ones. Data bars mark the 7-day costs, cell comments explain how ratings were determined, and frozen panes keep the headers visible during scrolling.

**A second format for groups.** When several people will choose together, a follow-up prompt can ask Claude to turn the same data into a PowerPoint presentation, such as one slide for each destination showing key stats, images, and pros and cons.